**I keep hearing there's an Airtable plugin for Claude. What does it actually let Claude do?**

The Airtable plugin appears in the Claude plugin marketplace on claude.com, and its listing says the plugin "makes Claude fluent in Airtable." It names three areas of that fluency. The first is creating bases and schema, so Claude can set up the structure that data lives in. The second is working with records, the entries stored in those bases. The third is sharing UI for collaboration, which the listing's short summary calls the collaboration UI. The plugin also bundles the official Airtable MCP server.